**Q: I'm about to mint a new key with broader scopes to get past `Local sessions are not available.` in the Compliance API. That should fix it, right?**

A new key won't help. This 404 message means the local session endpoints (for sessions that run on users' machines) are unavailable to your parent organization. No key, scope, or setting on the customer side changes the response.

It also has nothing to do with which session you asked for: the response doesn't depend on the session ID, and the list endpoint `GET /v1/compliance/apps/sessions/local` returns it too. The condition can be temporary, so hold on to your queued session IDs and retry on the next scheduled run.